**Marked images and the models named on a request**

A marked image is any image block in a Claude Messages request that sets `"oversized_image": "error"` in its `transformations` field. Its rejection depends on the limits of every model the request names. A standard-tier model refuses a marked 1920×1080 image, which it would downsize to 1456×819, whereas that size fits the high-resolution tier. With the server-side fallback beta, a marked image is never served resized, whichever mode is in use.